The Fastly Agent Toolkit, Fastly's six-skill plugin in the Claude plugin marketplace, is used by installing individual skills according to the user's workflow. As an example, Fastly's listing suggests adding the `falco` and `viceroy` skills when developing Fastly Compute apps in Rust. Once installed, the skills activate automatically based on context.